**New to this. Does the merchant agent in Claude for commerce plug into the same interface as the shopping agent, and what areas does it know about?**

The merchant agent has a backend interface of its own. In Claude for commerce, the open-source blueprint for commerce agents on Claude, this is the agent that supports the people running the store, and its interface connects to your analytics, catalog, inventory, pricing, and campaign systems.

Five skills define its working areas:

1. performance insights
2. inventory and operations
3. catalog and listings
4. pricing and promotions
5. marketing campaigns

The customer-facing shopping agent uses a separate interface over catalog, cart, preferences, order, policy, and fulfillment services.